Custom subagent definitions and listed skills each get token counts in Claude Code's `/context` data, with two gaps to expect. Built-in subagents don't appear, and the skills array is missing entirely when no skills contribute tokens. A subagent entry has `agent_type`, `tokens` and a `source` like `userSettings`, `projectSettings` or `plugin`. A skill entry has `name`, `source` and `tokens`, plus `plugin_name` for plugin skills. The TypeScript Agent SDK (v0.3.232 and later) exposes them as `agents` and `skills` on `SDKContextUsage`.

```typescript
// usage is an SDKContextUsage
for (const a of usage.agents) console.log(a.agent_type, a.source, a.tokens);
for (const s of usage.skills ?? []) console.log(s.name, s.plugin_name, s.tokens);
```